The "detection flywheel" is the phrase Anthropic uses in "Preparing your security program for AI-accelerated offense" for a process with four parts: ingesting threat intelligence, generating candidate detections, hunting for matches, and tuning what fires. Anthropic says all four are now within reach of frontier models, which can run the process end-to-end. It recommends letting models drive the flywheel as one way to reduce incident response time.